The Enterprise Admin API key required by the Spend Limits API comes from the Claude Enterprise organization's primary owner. That person creates the key in claude.ai and chooses its scopes there. Two scopes are relevant: `read:spend_limits` authorizes the `GET` endpoints, and `write:spend_limits` authorizes the `POST` and `DELETE` endpoints. A developer requesting a key should tell the primary owner which of these methods the integration will call.